**Scheduling a new Datadog downtime**

Suppressing Datadog monitor notifications for a planned window means telling the API what the downtime covers and which monitors it applies to. Those two things go in `scope` (for example `env:prod`) and `monitor_identifier`, and neither may be omitted. Monitors are picked either by ID or by tags:

```json
{"monitor_id":<id>}
{"monitor_tags":[...]}
```

The `start` and `end` values under `schedule` must be ISO-8601 timestamps whose UTC offset is zero. Per the datadog-api skill in Anthropic's claude-tag-plugins repository, these attributes sit inside a `data` object of type `downtime`, sent to `POST /api/v2/downtime`.